The March close files at Hannah's company are scattered: one subledger in her downloads, another in an email attachment, the rate sheet on her desktop. She wants Claude Cowork to reconcile intercompany balances and isn't sure how to hand it everything or where the results will land.

Cowork uses a working folder for this. Hannah drags both entity subledger exports, the FX rate sheet, her journal entry (JE) template and last month's recon into one folder, then points Cowork at it. A folder such as FY26-Close / Intercompany / March might hold subledger-US-mar.xlsx, subledger-EMEA-mar.xlsx, fx-rates-mar-2026.xlsx and JE-template.xlsx, and the folder path shows in Cowork's chat bar. The same location serves as input and output: Cowork reads the files from it, then writes the matched workbook and the JE draft back to it, next to the exports they came from.